The Set Workspace Rate Limits endpoint of the Claude API (beta organization API) has two path parameters, and both are strings. `workspace_id` is the ID of the workspace. `rate_limit_id` is the `id` of the organization's rate-limit entry for which overrides are being set. They appear in the URL in this order:

```
POST /v1/organizations/workspaces/{workspace_id}/rate_limits/{rate_limit_id}
```